The job-post-builder skill in Anthropic's Small Business plugin gives its reasoning for keeping a user's existing document format. In the skill's view, a person who has already settled on a format has usually done so for a reason. It adds that a silent rewrite "reads as the skill knowing better." Claude is therefore told to follow the format of the job post, interview guide or offer letter that the user already has.